**`/compact` or `/clear`: which is cheaper in Claude Code? I've been compacting constantly because I thought it was a free cleanup.**

`/compact` isn't free. To summarize your conversation it has to read that conversation, so compacting a large context is a large request in its own right. `/clear`, by contrast, costs nothing.

Choose according to whether you need continuity. If you want to carry on with a summary of the work so far, `/compact` provides that. If you'd rather have a fresh start, for instance when switching to unrelated work, use `/clear`.